`served_version_id` is already set on the plugin returned by `POST /v1/organizations/plugins` in the Claude Enterprise Plugins API. That one call creates the plugin, stores its first version, and makes it the served version (the one members get), so no separate version upload follows. The example response for a plugin named `sales-toolkit` includes these fields, with the served and latest version IDs identical:

```json
{
  "served_version_id": "pluginver_01Km7tL4pR9xF5sU2zV3jP6q",
  "served_version_pinned": false,
  "latest_version_id": "pluginver_01Km7tL4pR9xF5sU2zV3jP6q",
  "organization_installation_preference": "available",
  "organization_installation_preference_inherited": true
}
```